Fetch the resource and set your state from what it says: that is how a Claude Managed Agents (beta) webhook consumer stays correct, because events may be delivered out of order. An archive notice (`.archived`) can trail the deletion notice (`.deleted`) for the same resource. Likewise, the event for a completed outcome evaluation iteration, `session.outcome_evaluation_ended`, can land after `session.status_idled` although the outcome came earlier.